**Okay, so Claude ran out of `max_tokens` partway through a turn in my streaming agent. Is that always something I need to abort on?**

It depends on what the turn contains. In the beta tool runner of the Claude TypeScript SDK, a plain text answer that hits `max_tokens` simply ends the loop, and the runner returns the truncated text as the final message. A turn that carries a tool call is different: its input may be incomplete yet still pass schema validation, so stop before the tool executes. Releases of `@anthropic-ai/sdk` before 0.121.0 run that turn's tools anyway. Look for a `tool_use` block to tell the two cases apart:

```typescript
const message = await messageStream.finalMessage();
const hasToolUse = message.content.some((b) => b.type === "tool_use");
if (hasToolUse && message.stop_reason !== "tool_use" && message.stop_reason !== "pause_turn") {
  throw new Error(`tool turn ended with ${message.stop_reason}`);
}
```

Here `messageStream` is one iteration of `for await (const messageStream of runner)`.